Anthropic's Agent Skills webinar names three kinds of work for which Skills, the reusable workflows Claude can execute, are a good fit: specialized tasks, repeatable workflows and complex multi-step processes. As examples of tasks that Skills can automate, the webinar points to customer prep work and enterprise document creation, both described as work that used to take hours.